After an interrupt in a Claude Managed Agents session (beta), your application may still hold custom tool calls that it has not executed yet. Custom tools are the tools that your own code runs for the agent. Before executing a pending one, confirm that it is still open. Any call that closed before your application ran it should be skipped, and an interrupt is one way a call becomes closed.